**Q: What happens, in order, when I run /roadmap-update?**

The roadmap-update skill in Anthropic's Product Management plugin lays out a four-step workflow for Claude. First comes understanding the current state, either by pulling items from a connected project tracker or by asking you for the roadmap. Second is determining the operation, where Claude is told to ask what you want to do, such as adding an item or moving a timeline. Third is generating a roadmap summary that covers status, items, risks and dependencies. The fourth step is following up, with offers such as formatting the roadmap for a specific audience or drafting communication about the changes.